**Registering for a Zoom VOD channel and listing registrations**

A registration for a Video On-Demand (VOD) channel is made in the Zoom Events API by sending POST to the channel's `registrations` path, while GET on that path returns the existing registrations.

```
POST https://api.zoom.us/v2/zoom_events/hubs/{hubId}/vod_channels/{channelId}/registrations
GET  https://api.zoom.us/v2/zoom_events/hubs/{hubId}/vod_channels/{channelId}/registrations
```

Although the path says "registrations", the operation ID for the POST call includes the word "Ticket": the Zoom plugin's endpoint inventory in Anthropic's knowledge-work-plugins repository calls it `VODTicketRegistration`, and it calls the listing `ListVODRegistration`.